At a small logistics company, three dispatch coordinators each ask an AI assistant questions in their own private sessions. Nobody sees what the others asked, two of them end up drafting the same carrier update, and their manager learns about it afterward.

The carrier update belongs to the whole team, and Claude Tag is meant for exactly that kind of work. With Claude Tag, Claude is part of the team's Slack workspace. A coordinator tags Claude in Slack and delegates the update in the open, which keeps everyone in the loop. The other two coordinators and the manager can then see that the job has been handed off. The question to ask when choosing Claude Tag is whether the work is the team's shared work, since open delegation is what the product is built around.